**Test connection says it cannot run. Claude Desktop on 3P, Amazon Bedrock, named AWS profile. Bad credentials?**

Not necessarily. With a named AWS profile or with in-app AWS sign-in, the **Test connection** button sends its short test request through the app's Claude Code runtime, which Claude Desktop on 3P has to download. If the app has not yet finished downloading that runtime, the test reports that it cannot run. Wait a moment and try again. While you wait, confirm that the **Models** list has at least one model, because the test sends its request to a model from that list.